**Q: I'm scoping a project and need two things settled about Enterprise Frontier Safeguards: who is allowed to enable it, and who is allowed to benefit from it?**

Enabling Enterprise Frontier Safeguards (EFS) requires approval: only companies that Anthropic approves can turn it on. The program is in beta.

As for who it serves, the default scope is your organization's internal use only. Offering EFS to your customers is possible only if Anthropic approves your company to do so. In planning terms, treat these as two questions. Being approved lets your company turn EFS on for internal use, and a plan that includes offering EFS to customers depends on Anthropic approving that offering.